The plan at a restaurant menu-translation startup was to register the receiving address now and pick the notifications later. The developer sent the create request with an empty list of event types and got a `400`.

Organization webhooks, in beta on the Claude API, reject a create request that lists no event types. The fix is to name at least one accepted type in `enabled_events`, as in this Python SDK call:

```python
endpoint = anthropic.Anthropic().beta.organization.webhooks.create(
    url="https://example.com/anthropic-webhooks",
    name="Key status",
    enabled_events=["external_key.failed"],
)
```

A `400` also comes back when `url` breaks the endpoint URL rules. In both of these cases, the error message says what's wrong, so it is worth logging in full. An organization with no default workspace, which is where Anthropic stores endpoints, gets a `400` as well.